The phrase "a redlined Word document with tracked changes and margin comments" is the explicit request to use when Claude summarizes its contract edits instead of marking them in the document itself. It names the file type, a Word document, along with the two kinds of markup wanted, so the request is clearly for edits placed inside the contract and not for a description of them.